**`anthropic_beta_deployment` on `terraform destroy`**

`anthropic_beta_deployment` manages a scheduled deployment for Claude Managed Agents through the Anthropic Terraform provider, using a beta API. When `terraform destroy` removes it, the deployment is archived rather than deleted. The archive is permanent, and the deployment's schedule ends because of it. The provider puts deletion protection on some resources by default; a destroy stops with an error for as long as that protection is on.